Anthropic's Zero Trust for AI agents guide describes what happens when behavior baselines and anomaly detection are combined with automated response. An agent that deviates from its established behavior patterns can trigger automatic privilege reduction or full shutdown before it causes damage. The guide attaches three conditions to the automated response: it should be defined by the organization, appropriate for the risk, and designed for minimal operational impact.